**Beginner question: I keep seeing "adaptive thinking," "extended thinking" and "effort" around the Claude API. How do the three relate?**

The first two are modes of thinking, and the third is a control. With adaptive thinking, which Claude Sonnet 5.5 uses by default, the model itself decides how much to think. You steer that decision with the effort parameter, which controls thinking depth, latency and cost. Pick an effort level for each workload instead of assuming that one level suits everything you run.

Extended thinking is a different, manual mode found on earlier models, where the developer sets `budget_tokens`. So if a tutorial has you setting `budget_tokens`, it is describing extended thinking on an earlier model, not adaptive thinking.